**How to add a missing brand with the QuickDesign skill**

These steps describe how the QuickDesign skill has Claude handle a request for ads from a brand that is not in Spy Brands, the competitor ad library of the QuickDesign CLI (`@quickdesign/cli`).

1. **Ask first.** Confirm with `AskUserQuestion` before adding anything. The add burns no user-visible credits, but it hits Meta Ad Library and creates a public database row that other users see in `spy brands` lists.

2. **Find the Facebook page, within limits.** If the resolution strategies fail, do not keep looping. Tell the user that the brand can't be added in this turn and suggest that they get the Facebook URL manually.

3. **State the plan.** Before running the command, put the step, the cost and the latency in the plan summary: 0 credits (a server-side Meta API call) and about 10 seconds.

4. **Register the brand.**

```bash
quickdesign spy add <facebook-input> --human
```

The response waits on the Meta Ad Library scrape. A single "fetching first ads" line appears in stderr meanwhile, including in auto mode.

5. **Check that it is the right brand.** QuickDesign's backend (the BFF) does not validate that the Facebook page belongs to the brand the user named, so a page found by web search may be wrong. Show the page name, ID, slug, category and first ad titles. Flag an obvious mismatch at once, because no `spy remove` command exists yet.

6. **Return to the original task.** That might be listing the new brand's active ads:

```bash
quickdesign spy brand-ads <new-id> --status active --sort most_impressions --human
```

It could equally be `spy best-ads` or a Brand DNA scrape, depending on what the user asked for.